Priya, a backend developer, added a plugin (a package of skills, connectors, and sub-agents) in Claude on the web this morning. In her terminal, Claude Code shows no sign of it.

Plugins that a user installed, along with those the organization distributed to them, sync to Claude Code under specific conditions, and Priya can check each one:

- Claude Code must be v2.1.273 or later.
- She must be signed in with her Claude account. Sync doesn't happen with an API key, or when Claude Code runs on a cloud provider such as Amazon Bedrock.
- Sync occurs once each time Claude Code starts, so a session opened before she added the plugin needs a restart.
- If she originally signed in on an older version, sync begins within a few hours. Running `/login` again starts it right away.